The public-disclosure question is the fifth of seven intake questions in the invention-intake skill of Anthropic's ip-legal plugin (claude-for-legal repository). It asks "Has it been publicly disclosed?" and then lists eight forms that disclosure could take: published, sold, offered for sale, demonstrated at a conference, shown to a customer under an NDA, posted to a public repo, written up in a paper, or included in a product release note. If the answer is yes, the user is asked when and where.